Customers who ask whether Anthropic makes a BAA available have a direct answer on the commercial side: it does. For products such as the Anthropic API and Claude for Work, the BAA accompanies what Anthropic calls a HIPAA-ready configuration. That configuration is the HIPAA-related item among Anthropic's four compliance credentials, and Anthropic's Trust Portal offers further information about it along with the others.